A note in a review file saying analytics were left out would signal to its reader that work is still outstanding, even though nothing is. For that reason, when the advisor hasn't agreed to save a portfolio, the file carries no pending figure, gap line or stand-in number, and the Data Note, Executive Summary and memo say nothing on the subject. The advisor learns why from one chat line in Step 6's close. That arrangement comes from portfolio-rebalance-review, a skill in Anthropic's Claude for Financial Advisors plugin.